**The migration log and the server log in self-hosted Claude Managed Agents**

The migration log of self-hosted Claude Managed Agents records the database schema change that runs before the servers start. The server log picks up from there and records what happens afterward. A Docker Compose deployment prints the two together with one command, run in the Compose directory, which is the directory that holds `docker-compose.yml`:

```bash
docker compose logs migrate cma-server
```